# How a runner checks its path to the self-hosted Agent Proxy

In a Claude Code setup with a self-hosted Agent Proxy, sessions run on runners and send their requests through the proxy. A runner that has the proxy's address tests that path before every session. It gets 5 seconds to open a connection and finish a TLS handshake. If that doesn't succeed, the runner fails the session with a message that contains `reach the self-hosted agent proxy at`, the proxy's host and port, and a reason.

The reason falls into one of three groups, and each group has its own checks.

**Connection failure.** Confirm that the proxy is running. Then confirm that this particular runner resolves the proxy's host name and reaches its port.

**Certificate or TLS handshake failure.** The port in the address must be the proxy's TLS port. The certificate presented there, either the listener certificate `tls.crt` or a TLS terminator's certificate, must name the host in the proxy's address and must not have expired. The runner also has to trust both certificate authorities (CAs).

**The runner couldn't use its CA or client certificate files.** These checks concern the runner's own files. Each one has to be valid PEM, and the client key has to match the client certificate.

Different wording can point to the same causes. A runner that registers or polls through the proxy can log `on the way through the self-hosted agent proxy at` or `refused the connection (no readable reply)`. Either line calls for the same checks: the connection, the TLS certificate, and the CA and client certificate files.